**Do Claude agents in Notion get better with use, or does someone have to keep rewriting their instructions by hand?**

According to Anthropic's case study, performance improves over time without manual maintenance. In Notion's Claude Managed Agents setup, completed work feeds back into Notion's shared skills database, the collection of skills that agent sessions draw from. Claude identifies lessons from finished tasks and updates those skills. Future sessions then draw from the updated versions, which is how the lessons from earlier tasks reach later ones.